# Code review: a runner start script that exits on a write error

The script under review launches a runner for a Claude Code self-hosted environment, a public beta feature on Team and Enterprise plans.

```bash
set -e
claude self-hosted-runner --environment-secret-file /etc/claude/environment-secret --base-dir '<writable-dir>' --log-file "$HOME/runner-mirror.log" &
echo "runner started"
```

**Comment 1: shared output.** The script and the runner share stdout and stderr, and the runner switches that shared pipe or socket to non-blocking mode. Once the pipe is full, a write by the script fails with `Resource temporarily unavailable` where it would otherwise wait, and `set -e` then ends the script. A script that starts the orchestrator has the same exposure.

**Comment 2: `--log-file` is not the fix.** It mirrors the log to a file while the runner continues writing to stdout and stderr. Add a shell redirect to a file the script's user can create, positioned before the `&`:

```bash
claude self-hosted-runner --environment-secret-file /etc/claude/environment-secret --base-dir '<writable-dir>' --log-file "$HOME/runner-mirror.log" >> "$HOME/claude-runner.log" 2>&1 &
```

**Comment 3: leave `--log-file` in.** The redirect doesn't alter what that file receives. The flag also matters for diagnosis: when the host isn't signed in with `claude auth login`, `claude self-hosted-runner doctor`, the guided diagnosis command, reads the runner's log only if the runner was started with `--log-file`.

**Comment 4: the two files differ.** The base directory startup failures, meaning `cannot create or write to base directory` and the timed-out check, go to stderr before `--log-file` is opened. They will be absent from the mirror, and after this change they land in `claude-runner.log`. The script's own output still goes where it went before.